**Q: We've set up automatic diagnosis when a metric goes out of range. How do we tell whether it's paying off?**

Anthropic's AI-native SDLC playbook gives measures for this pattern, which it calls closing the loop: a script detects that a metric has breached a control band, and Claude writes its diagnosis as an `intent.md` file for people to triage.

The leading indicator is the time from band breach to an `intent.md` in the triage queue, set against the old time from incident to post-mortem action. The detection script's log holds the breach timestamp and tier.

Two lagging indicators follow. One is the share of findings that become merged fixes, found by comparing the triage queue with actual PR history. The other is repeat incidents of the same class, which should fall as fixes add cases to the eval suite.